Does the service behind your agent's MCP server support OAuth? The answer guides which vault credential to define with the beta Anthropic Terraform provider. If it does, pass over the long-lived static token and choose a credential that comes with a refresh token. That preferred option is the `mcp_oauth` credential, configured on an `anthropic_beta_vault_credential` resource. The preference applies only where OAuth is supported by the service.